**Getting more than 20 Claude Tag Bundles per request**

A request that lists an organization's Claude Tag Bundles through the Claude API has a default page size of 20 items. The page size can go as low as 1 or as high as 100, which is the maximum. The setting that controls it is the optional integer query parameter `limit` on the beta List Bundles endpoint. For the largest page allowed:

```
GET /v1/organizations/claude_tag/bundles?limit=100
```